**Q: The README for Anthropic's small-business plugin says skills pause before taking action. Does that mean Claude should check with me before it reads my QuickBooks or email for a business pulse?**

No, not for reading data. The README's promise is that nothing sends, posts or gets paid without the owner's say-so. For data pulls, the business-pulse skill tells Claude not to ask questions like "should I check QuickBooks?" or "can I read your emails?" An owner who invoked the pulse, the skill's business briefing, has already implicitly approved the pull. The skill's gotchas file says its core value is doing the work without prompting, so asking defeats the purpose and erodes trust in the skill as an autonomous assistant. Its bad example costs three more round trips before anything useful is delivered.